**Q: My understanding is that each call Claude joins through Claude Meetings gets its own page in claude.ai, and that coworkers on the invite can edit what Claude built. Correct?**

Yes. For every meeting, Claude Meetings adds a separate page in claude.ai that holds the notes, the transcript and anything Claude built during the call, such as a doc or a whiteboard. People from your organization who are on the invite can see that page and edit what Claude made. If a colleague who wasn't invited needs the material, the page can be shared with others in your organization from the page itself.